**Tool event types in a Managed Agents session**

The Managed Agents session event stream in the beta Claude API has separate event types for each kind of tool:

- `BetaManagedAgentsAgentToolUseEvent` and `BetaManagedAgentsAgentToolResultEvent` report the invocation of a built-in agent tool and the result of its execution.
- `BetaManagedAgentsAgentMCPToolUseEvent` and `BetaManagedAgentsAgentMCPToolResultEvent` do the same for a tool provided by an MCP server.
- `BetaManagedAgentsAgentCustomToolUseEvent` is emitted when the agent calls a custom tool.